The same custom tool, say `run_tests`, may be eligible for a delayed result in one call and ineligible in another. If Claude calls it directly on `claude-opus-5-6`, the application can reply with `status: "running"` and report the outcome minutes later. If Claude's code issued the call, that path is closed. Calls made by Claude's code belong to programmatic tool calling, and on the Claude Messages API they can't be async calls. An application that uses both features should also expect limits, since programmatic tool calling has limits when used with async tools.